**Four ways a contract review goes wrong**

Anthropic's Small Business plugin, kept in the anthropics/knowledge-work-plugins GitHub repository, includes a contract-review skill. One of its reference files, `gotchas.md`, lays out four edge cases in contract analysis, each shown as a Bad response paired with a Good one.

The first case is flagging standard boilerplate. Claude is told to keep red flags for terms that are genuinely non-standard and to leave out any clause that is both boilerplate and fair. The reasoning is that over-flagging teaches the user to ignore the summary: "If everything is a red flag, nothing is."

The second case is overlooking clauses that are missing. According to the file, a small or medium business is often put at more risk by an absent protection than by an unfavorable clause. Its examples are a liability cap, a change order process and a consequential damages waiver. When one is absent, the default legal position fills the gap, and it usually favors the counterparty, meaning the other side of the deal.

Truncating large PDFs is the third. The file says that contracts longer than 20–30 pages often place their most dangerous terms at the back, in exhibits, schedules or "Order Forms." A review that stops at page 15 misses key terms without any warning to the user.

The last case is ignoring whether the contract is a counterparty's template or a negotiated draft. Pushing back hard on a startup's first draft is different from pushing back on a Fortune 500 procurement template, which the file says is often non-negotiable on 80% of its terms. Recommendations are meant to fit that context.

The plugin states that it does not provide legal advice and that the user, and where appropriate a qualified professional, should review its outputs before use.